The header value `interleaved-thinking-2025-05-14` identifies the beta for interleaved thinking, Claude's thinking between tool calls. Two models depend on it: Claude Opus 4.5 (`claude-opus-4-5-20251101`) and Claude Haiku 4.5 (`claude-haiku-4-5-20251001`). For them the beta is one of two requirements, the other being extended thinking. Note that extended thinking is deprecated on Claude Platform.